**Q: How do I keep the same effort level I had on Claude Sonnet 5 after moving to Claude Opus 5.6? My requests don't mention effort anywhere.**

Set it explicitly. With effort omitted, Claude Opus 5.6 runs at `medium`, while Claude Sonnet 5 defaulted to `high`, as did Claude Sonnet 5.5 and Claude Opus 5, 4.8, 4.7, 4.6 and 4.5. Your unchanged request therefore runs one level lower. To restore the earlier level in the Messages API, set `output_config.effort` to `high`:

```json
{
  "model": "claude-opus-5-6",
  "max_tokens": 4096,
  "output_config": { "effort": "high" },
  "messages": [{ "role": "user", "content": "..." }]
}
```

The Java and PHP SDKs call the field `outputConfig.effort`, and C# and Go call it `OutputConfig.Effort`. Alternatively, test several levels on your workload before you choose one.